Gabriel manages a three-person team at a museum and is drafting the schedule for a tool that turns curators' notes into exhibit labels using the Claude API. He has allotted almost no time before coding starts, and his lead developer objects.

The team has picked a workflow, a predefined series of calls to Claude, and workflows require more upfront planning and design work than agents. The developer has to know the exact sequence of steps and the exact inputs to the flow, and has to divide the big task into smaller, specific subtasks. In an agent, Claude gets basic tools and formulates the plan itself.

Gabriel adds a design phase in which the team lists the inputs, names each subtask and fixes their order. In return for that planning, a workflow offers more predictable execution and is far easier to test.